A solo advisor in a small town spends more time than she likes working through investment options, and her clients keep asking for conversations about their own circumstances. She wants to know whether an investment provider has connected its offerings to an AI tool with that trade-off in mind.

Vanguard has an integration with Claude, Anthropic's AI. On Anthropic's Claude for Financial Advisors page, Vanguard said: "Our integration with Claude expands access to Vanguard investment solutions, freeing up advisors' time to deliver more personalized service."

Vanguard framed the integration as part of its commitment to helping advisors spend more time with clients and less time navigating complexity. The claim has two linked parts, both of them Vanguard's own: advisors get wider access to Vanguard investment solutions through Claude, and the time this frees can go to more personalized service.